**`grantWindowsProfileRead()` in Anthropic Sandbox Runtime (srt)**

`grantWindowsProfileRead({ srtWin })`, or `srt-win profile grant` on the command line, lets a person apply the Windows (alpha) profile read grant of Anthropic Sandbox Runtime (srt) as themselves when the install did not. The install grants read access only if its process runs as the person using the session it is in. It skips the grant, explaining why in `profileGrant.reason`, when run as another account on someone's desktop (an administrator's elevated prompt or `runas`), as a service account in a machine-wide deployment, or where the session's owner cannot be determined. Rerunning the install as that person also works.